Knowing which Claude model you are leaving often points to the prompting guide that describes the step forward. From Haiku 4.5, read the Haiku 5.5 guide. Sonnet 4.6 is the baseline for Sonnet 5, and Sonnet 5 for Sonnet 5.5. Opus 5 is the baseline for Opus 5.5, and Opus 5.5 for Opus 5.6. Opus 4.8 is the baseline for Fable 5, and Fable 5 for Fable 5.1. Two Anthropic guides use broader comparisons: prior Opus models for Opus 5, and earlier models for Fable 5.2.